**We've built plenty of these plans, and I figure a template like Anthropic's value-creation-plan skill stops at revenue and cost levers. Does it leave out the strategic side?**

It doesn't. Alongside revenue growth and margin expansion, the `value-creation-plan` skill in anthropics/financial-services has a third group titled "Strategic / Multiple Expansion", with five levers. Platform building covers add-on acquisitions and tuck-ins. The recurring revenue shift moves the business from project revenue to recurring or subscription revenue. Market positioning means category leadership and brand building. Management upgrades are key hires made to professionalize the business. The last lever, ESG / governance, covers board formation and reporting improvements. All three groups sit in the skill's second step, value creation levers.